**Q: My WebSocket MCP server keeps dropping, and sometimes messages go missing or show up in the wrong order. What should I try?**

The plugin-dev toolkit's reference on MCP (Model Context Protocol) server types for Claude Code plugins treats these as two separate problems.

For dropped connections, it advises implementing reconnection logic, checking network stability, verifying that the server supports WebSocket, and reviewing firewall settings.

For message delivery problems, it advises implementing message acknowledgment, handling messages that arrive out of order, and buffering messages during disconnection. Since you are seeing both symptoms, both sets of advice apply to your plugin's server.